**Q: When would the build-connector skill in the small-business plugin build an actual Zap, and what rules apply?**

A Zap is the exception in Anthropic's build-connector skill. It is a standing automation on Zapier's side that runs around the clock without Claude: an event fires and the Zap acts. The skill says to build one only when the owner needs something to happen while nobody is talking to Claude. Because a Zap keeps running and billing on its own, three rules apply. It must be named explicitly in the consent step. It needs a name the owner can identify in the dashboard six months later, such as "Claude: ServiceTrade open work orders" instead of "Zap 47". And it is turned on only after a test run passes.